**Worked Example: The Claude Opus 5.5 Price Change and the Shape of a Bill**

With Claude Opus 5.5, Anthropic lowered two kinds of price for usage billed by the token. Input and output tokens became 20% cheaper, and reading a cached token became 60% cheaper. The effect on a bill depends on how much of it is cache reads. The figures below are hypothetical, apply only those two cuts, and assume the same tokens are used before and after.

*Bill A* totals 100 units: 50 for cache reads and 50 for input and output. After the cuts, cache reads cost 20 and the rest costs 40, for a total of 60.

*Bill B* also totals 100 units, but 70 are cache reads and 30 are input and output. The cuts bring these to 28 and 24, for a total of 52.

Identical price changes save more on Bill B because more of it is re-read context. Anthropic made this argument about real traffic. Its aggregate Claude Code data from March to September 2026 showed context per request growing 2.6x and the input-to-output token ratio rising from 189:1 to 324:1. Anthropic therefore said the price change saves token-billed customers more on current Claude Code traffic than it would have six months earlier, and it noted that cache reads make up the majority of agentic and coding costs.

Anthropic's own overall estimate is that Opus 5.5 costs about 40% less to run than Claude Opus 5 for typical token-billed workloads, with the greatest difference in longer-running, higher-context sessions.